An engineer building an expense app uses storage that takes receipts as a form submission with many fields. He also stuffs the whole folder tree into the value that his server hands Claude to bring back on the follow-up call. Claude refuses his server's requests for the file.

Receiving files in a Claude connector from the Connectors Directory relies on File Uploads and Downloads (`io.modelcontextprotocol/files`), an experimental MCP extension. The server answers the first call with an upload request that holds targets (where to send each file) and a `requestState` string that comes back in the second call.

A target's form is limited to 32 fields, with names up to 128 bytes, values up to 8,192 bytes, and 65,536 bytes in all. Beyond that, Claude refuses the upload request. `requestState` should stay under 32,000 ASCII characters, or Claude can refuse the request. He trims both the form and the state.